**`type` in four styles of PHP and Ruby request**

`type`, when it is a required field with one possible value, is handled according to how the request is written in the Claude PHP and Ruby SDKs for API version `2026-10-21`:

- PHP `with()` call: the argument is no longer accepted.
- Ruby v2 model instance: `type:` has a default and can be omitted.
- PHP array: `'type'` is still needed.
- Ruby hash: `type` is still needed.

```ruby
Anthropic::Beta::Sessions::BetaManagedAgentsTextBlock.new(text: "Hello Claude!")
```